**Q: `uvx <package>==1.2.3` is an exact version. Why doesn't the Claude plugin directory accept it as pinned?**

A PyPI version alone doesn't fix which code runs, because a project's owner can add files to a release after publishing it. To pin Python packages, an organization with Verified status starts the server with `uv run` and commits a `uv.lock` containing a wheel from PyPI for each package. Use this `.mcp.json` entry with your own server name and script, keeping the options in this order:

```json
{
  "mcpServers": {
    "my-server": {
      "command": "uv",
      "args": [
        "run",
        "--directory", "${CLAUDE_PLUGIN_ROOT}",
        "--project", "${CLAUDE_PLUGIN_ROOT}",
        "--frozen", "--isolated", "--no-dev", "--no-build", "--no-config", "--no-python-downloads",
        "${CLAUDE_PLUGIN_ROOT}/server.py"
      ]
    }
  }
}
```

Claude Code sets `${CLAUDE_PLUGIN_ROOT}` to the plugin's installation directory.